`openshell policy update` changes network rules only, and it affects only the one NVIDIA OpenShell sandbox it names. A running sandbox picks up the change within about ten seconds, and a stopped one picks it up at its next start. The change survives stop and start. Editing `policy.yaml` works differently in the OpenShell quickstart for Claude Managed Agents: an edit to any part of the file reaches new sandboxes only, meaning new sessions, because `on-work.sh` reads the file at the moment it creates a sandbox.